An IT support technician gets tickets from colleagues whose Claude requests in Office gave up after different lengths of time: one after half a minute in Word, another after two minutes in a browser. She wants to know whether this is random.

It is not. Claude for M365 sends each step to Office and waits a fixed time, which depends on the kind of step:

- A step where Claude runs code: 90 seconds.
- Other steps, such as writing cells: 5 minutes on the desktop, 2 minutes on the web.
- A Word text edit: 30 seconds.

A heavy step or edit can time out at these limits. A timeout ends only Claude's wait, and Office continues the step. She can tell colleagues to let Office respond, save, and ask for a smaller step.